A sheet-music app stores scores as plain text and lets Claude fix wrong notes. Since an upgrade to `text_editor_20250728`, the branch of its handler that rolls back a change has never run, and the developer suspects a bug.

The cause is the text editor tool's version history. `undo_edit` shipped in the initial `text_editor_20241022` (October 22, 2024) and was removed in `text_editor_20250429` (April 29, 2025). The `text_editor_20250728` release (July 28, 2025) did not restore it. To keep rollback, the application can copy each file before Claude edits it, as in this Python helper:

```python
import os
import shutil
import uuid

def backup_file(file_path, backup_dir):
    """Create a backup of a file before editing."""
    backup_name = f"{uuid.uuid4()}-{os.path.basename(file_path)}"
    if os.path.exists(file_path):
        return shutil.copy(file_path, os.path.join(backup_dir, backup_name))
    return None
```

`backup_dir` should sit outside the directories that Claude can edit.